The `metadata` key in the `agent.md` frontmatter of Field monitor, a Claude Managed Agents quickstart that scans software blogs and writes a weekly brief, tags the agent with a single key-value pair. The key is `template` and the value is `field-monitor`.

```yaml
metadata:
  template: field-monitor
```